When a warehouse adds a new carrier, Priyanka's MCP server gains extra operations while it is running. Clients that are already connected need to hear that the set of things the server offers is now different.

Notifications handle this in the Node/TypeScript guide of the mcp-builder skill, part of Anthropic's anthropics/skills repository and written for projects already on v1 of the TypeScript SDK. A notification tells clients that server state has changed, and it is sent with `server.notification()`:

```typescript
// Notify when tools list changes
server.notification({
  method: "notifications/tools/list_changed"
});

// Notify when resources change
server.notification({
  method: "notifications/resources/list_changed"
});
```

Priyanka sends the first method when her tools list changes and the second when her resources, the data exposed by URI, change. The guide attaches a warning: "Use notifications sparingly - only when server capabilities genuinely change."